A research assistant at a small museum gathers exhibition details from partner websites with a Claude-driven browser agent. He cares about what the pages say and show, and sees no reason to offer the agent console output or network traffic.

The Claude API's browser toolset lets him adjust these actions one by one. In the beta Messages endpoint it is a single `tools[]` entry of type `browser_toolset_20260801`, and its optional `configs` object holds overrides keyed by the name of each member, meaning each action in the toolset.

Among the page-reading and inspection members that accept overrides are `read_page`, `read_console`, `read_network`, `get_page_text`, `find`, `screenshot` and `zoom`. He writes overrides under `read_console` and `read_network`; members disabled through `configs` are taken out of the schema that the model receives. With no key present, `read_page`, `get_page_text`, `find`, `screenshot` and `zoom` stay on their defaults.